# Troubleshooting: context stays far above the clearing trigger

**Applies to:** the `clear_tool_uses_20250919` context edit in the Claude API (beta `context-management-2025-06-27`), which replaces old tool results with placeholders.

**Symptom.** You set `trigger` to 30,000 input tokens, yet requests still carry well over 100,000.

**Cause.** The trigger is not a ceiling. Clearing fires on the server only when the context is past `trigger` and the number of tool uses on record exceeds `keep`. Even then, the most recent `keep` results are left intact. If those results are large, the context remains large after clearing.

The Claude Cookbook's context engineering example (published March 20, 2026) showed this pattern. Its research agent read eight long files with a trigger of 30,000 and `keep` of 4. The run peaked at 173,137 tokens, against 335,279 without clearing. The peak roughly halved, but the retained recent reads held it far above 30,000.

**Fix.** Revisit `keep` and `trigger` with three questions about your agent: how large its tool results are, how often it goes back to them, and whether fetching them again is cheap. Moving these values shifts the balance between the agent relying on its notes and re-fetching content, so try several configurations on your own workload.

**Side effect to watch.** A run with clearing may make more tool calls than a run without it, because some results disappear before the agent has finished with them. For a local file that hardly matters, since re-reading is nearly free. For a rate-limited or slow API, each repeated call has a real cost, and that cost should weigh on how aggressively you clear.